Mei-Ling, a developer advocate preparing a live demo, wants her audience to watch an agent's progress and then see a rendered answer, without display code cluttering the screen. The `send_query` function from the Claude Cookbook's observability agent notebook (September 12, 2025) already does this. It lives in `observability_agent/agent.py`, wraps a Python Claude Agent SDK agent that uses GitHub tools, and internally calls three helpers from the Cookbook's `utils.agent_visualizer`:

- `reset_activity_context()` runs automatically at the start of each query.
- `print_activity()` gives real-time feedback during execution, with lines such as `🤖 Using: mcp__github__list_commits()` and `✓ Tool completed`.
- `display_agent_response()` renders the final result, and the `display_result` parameter controls it.

Her demo cell needs none of those calls:

```python
from observability_agent.agent import send_query

result = await send_query("What's the current CI status for facebook/react?")
```